**Reference: identity and expiry variables in the EFS bucket Terraform file**

The Terraform setup for an Enterprise Frontier Safeguards (EFS) customer-held Amazon S3 bucket takes its values through `-var` flags. Five of them decide whom the IAM roles serve and how long files last.

`bucket_name` is 3 to 63 characters drawn from lower-case letters, digits and hyphens, with a letter or digit at each end. It has to match the name typed into the Claude Console, or the name handed to the company that registers the bucket.

`organization_id` identifies the Anthropic organization. It is not an AWS Organizations ID. Copy it exactly, because Anthropic cannot use the roles if the value differs.

`user_profile_id` is empty by default. Set it, to a value beginning `uprof_`, when the bucket serves one customer of a company that offers Claude to its own customers, and pass it on every apply unless your copy has it written in. A value restricts the roles to calls Anthropic makes for that customer. An empty value opens them to calls for the whole organization in `organization_id`, possibly including the company's other customers.

`transcripts_expiry_days` defaults to 28 and accepts whole numbers from 1 to 28. Leave it alone unless Anthropic supplies a different number. An expired transcript turns into a noncurrent version, and that version expires 3 days afterward.

`review_expiry_days` defaults to 2555, roughly 7 years, and accepts 1 to 9999. It covers cases, summaries, notices, your responses and any object whose name starts with `review-`, though summaries follow whichever of the two expiry values is shorter. Files expire even when a review is unfinished, so exceed the case response time by at least 8 days. A changed value reaches existing files, and a lower one can expire older files and remove earlier versions. Expired, replaced or deleted files linger as noncurrent versions for the same period again (3 days at most for summaries) unless every version is deleted.